**Q: I'm new to Windows programming and a bit confused. I assumed the Zoom Video SDK just calls my callback directly the moment something happens. Isn't that how it works?**

No, on Windows there is a queue in between. The Zoom plugin for Claude describes the Zoom Video SDK as dispatching callbacks through Windows messaging. When an event occurs, such as a user joining or video starting, the SDK posts a message to your thread's message queue. Your application's message loop then has to retrieve that message with `PeekMessage` or `GetMessage` and dispatch it, and only then does your callback fire. An application that never processes those messages never completes the retrieval step, so its callbacks never fire.